A /forecast-scenarios skill is a skill of your own that saves the way you and Claude run a forecast. First tell Claude your rules for the task, such as your scenario sensitivities and memo format. Then ask:

```
Make what we've done in this task so far into a skill called /forecast-scenarios.
```

Review the skill, and save it if Claude hasn't already. From then on, it runs with your standards.